**Q: If my Zoom RTMS bot never gets the start webhook, I assume I can poll an endpoint for the WebSocket URLs instead?**

You cannot. The RTMS (Real-Time Media Streams) bot guide in the partner-built Zoom plugin, in Anthropic's anthropics/knowledge-work-plugins repository, states it this way: "No webhook = RTMS unavailable (no polling fallback)". After RTMS is triggered, the bot waits for the `meeting.rtms_started` webhook. Zoom uses that webhook to send the two addresses the bot needs, the signaling WebSocket URL and the media WebSocket URL. When the webhook does not arrive, the guide treats RTMS as unavailable. It lists a publicly accessible HTTPS webhook endpoint among the prerequisites for the bot.